Three hours into a refactor at claude.ai/code, Kofi's conversation with Claude is crowded with old logs. His usual workaround is to abandon the session, open another, and paste in a handwritten summary.

A Claude Code cloud session outside a project's threads has three commands that make this unnecessary. `/context` displays what currently occupies the context window, so Kofi can see where he stands. `/compact` frees up context by summarizing the conversation, and it takes optional focus instructions about what matters:

```text
/compact keep the test output
```

`/clear` begins a fresh conversation with empty context while staying in the same cloud session. Kofi still needs the failing test results, so he picks `/compact` with the instruction above. When he moves on to an unrelated bug in the same session, `/clear` is the better fit.